A CLAUDE.md file, which gives Claude Code context about a project, has no required format. It can document common bash commands, core utilities, code style guidelines, testing instructions, repository conventions, developer environment setup and project-specific warnings. Anthropic's November 2025 guide recommends keeping the file concise and human-readable, treating it like documentation that both humans and Claude need to understand quickly.